**Whether a task survives a disconnect on a Windows remote machine**

When Claude Desktop is disconnected from a Windows remote machine during an SSH session, the fate of a running Claude Code task depends on the SSH server. The task carries on if the server allows a program to continue after the connection that launched it has ended. One server on which tasks keep running in this way is Microsoft's OpenSSH Server, version 9.5.